The wedding season is ending, and a developer who built a toast-writing helper decides to cancel Claude Ultra. Most of this cycle's included Claude API credits are unspent, so he wonders whether he has to rush his last jobs through before canceling.

Canceling doesn't take those credits away. For Max, Ultra, and Team plans, a cancellation, a refund, or a downgrade to an ineligible plan (Free, Pro, and Enterprise aren't eligible) stops new credits when the plan ends. Credits already in the linked Claude Console organization stay usable until they expire.

His real deadline is the expiry date. Unused credits expire at the end of the billing cycle (monthly for annual plans) with no rollover. The **Promotional credits** section of `platform.claude.com/spending/billing` lists the amount and expiry date.